**Asking a GitHub monitoring agent two linked questions**

Checking a repository's continuous integration (CI) status and then asking about its failures takes two calls in the Claude Cookbook's Observability Agent notebook, dated September 12, 2025. The opening question about facebook/react carries no extra argument, while the question about flaky tests sets a flag that carries the conversation forward. Both go through the cookbook's own Python helper, `send_query`, which lives in `observability_agent.agent`.

```python
from observability_agent.agent import send_query

result1 = await send_query("What's the current CI status for facebook/react?")
result2 = await send_query(
    "Are there any flaky tests in the recent failures? You can only make one tool call.",
    continue_conversation=True,
)
```